A company that writes museum audio guides has finished a project and intends to close the museum's Claude Platform workspace. The project lead expects that closing it will sweep away the draft scripts, and that the final batch output can be fetched next week.

Both expectations are mistaken. The company is archiving the workspace because the museum's user profile, its `uprof_` customer record, can't be deleted while attached to an unarchived workspace. Archiving leaves the workspace's files and message batch results in place, and afterward they can be neither downloaded nor deleted.

The data work therefore happens before archiving:

1. Take out everything still needed, such as the final batch results.
2. Delete anything that has to be erased.
3. Archive the workspace, a step that can't be undone and stops all its requests.
4. Delete the user profile through a workspace that isn't archived.